**Writing a wrapper type around Managed Agents session creation. Which fields should be mandatory in it, and which can be left undefined?**

Mark two fields as required: `agent`, which is a string or an object referring to an agent you created earlier, and `environment_id`, a string naming the environment (the template for provisioning the session's container). These seven are optional: `title`, `resources`, `initial_events`, `vault_ids`, `budget`, `async_tools` and `metadata`.

The smallest Claude Managed Agents call in TypeScript is:

```ts
const session = await client.beta.sessions.create({
  agent: agent.id,
  environment_id: environmentId,
});
```

Some optional fields can't be supplied afterwards. `vault_ids` and `async_tools` are create-only, and a `budget` can't be added to a session that began without one.